Amara teaches piano and hopes to take an unpaid summer off next year. Past spending tells her only part of what she needs. She wants to see where her money is heading and to have her plans reflected in that picture.

PocketSmith Complete Access, a Claude marketplace connector for PocketSmith's personal finance software, has a planning side. According to the listing, it uses PocketSmith's forecasting engine to predict future cashflow and net worth. It also lets the user manage budget events, which PocketSmith describes as the events "that map out your future."

Amara connects her PocketSmith account and asks Claude in plain language for a cashflow or net worth forecast. She can manage her budget events the same way. The listed tools include `cash_flow_forecast`, `create_event` and `delete_event`.